Enabling `javascript_exec` in the beta browser toolset of Anthropic's Python and TypeScript SDKs has a network prerequisite. Egress rules, meaning restrictions on the browser's outbound connections, must already limit it to the hosts the task needs. The reason is that a script is able to send the page's content to any address the browser can reach. If those rules aren't in place, leave the member at its default, which is off.